The reply variable in a bakery's production scheduler is declared as `BetaMessage`, so the developer put `Beta` in front of the request class too. That guess is the mistake in the file.

Prefixes in the beta namespace of the Anthropic 13.1.0 C# package are inconsistent. The request class for `client.Beta.Messages.Create` is plain `MessageCreateParams`, taken from `Anthropic.Models.Beta.Messages`. The call's return type is prefixed nonetheless.

```csharp
using Anthropic.Models.Beta.Messages;

var betaParams = new MessageCreateParams   // no Beta prefix
{
    Model = "claude-opus-5-6",
    MaxTokens = 16000,
    Messages = [new BetaUserMessageParam { Content = "Plan tomorrow's oven schedule." }],
};
BetaMessage resp = await client.Beta.Messages.Create(betaParams);
```

The namespace is what makes this the beta request. `Anthropic.Models.Messages` defines its own `MessageCreateParams` for the non-beta `client.Messages` path, so the class has to match the client path being called.